To give Claude an image of a browser tab, a custom driver for the beta browser toolset encodes the capture as base64 and returns it with its media type. TypeScript uses a plain object with `data` and `mediaType`, while Python constructs `BetaScreenshotResult(data=data, media_type="image/png")`. The tab comes from `tab_id` on `BetaBrowserScreenshotInput`. The member doing this is `screenshot`; here `this.backend` wraps your automation library.

```typescript
protected override async screenshot(
  ctx: BetaToolsetCallContext,
  input: BetaBrowserScreenshotInput
): Promise<BetaScreenshotResult> {
  return { data: await this.backend.pngBase64(input.tab_id), mediaType: "image/png" };
}
```